**Zoom whiteboards from meeting summaries and strategy analysis**

Meeting-summary style input and strategy-analysis content each have their own whiteboard generator on the Zoom Whiteboard MCP server. The partner-built Zoom plugin for Claude, kept in Anthropic's knowledge-work-plugins repository, marks both generators as available and tells developers to validate the request schema, meaning the expected input shape, before using them. For a meeting summary the tool is `create_a_whiteboard_for_meeting_summary`, and for strategy analysis it is `create_a_whiteboard_for_strategy_analysis`.